Findings per scan should decline on a repository that has been through several runs, as fixes and evals build up. That trend, together with a comparison of what the scheduled scan caught against what surfaced in production or through external reports, shows long-run results. Earlier signals come from scan history and PR metadata: how many connected repositories have a schedule, and how long a reported finding takes to have its patch reach PR review. Anthropic's AI-native SDLC playbook of August 2026 uses these measures for recurring codebase scans with Claude Security.